A theater's lighting-cue planner was first sized for Claude Opus 4.1, on the assumption that reasoning from past turns drops away. The team is now moving it to Claude Opus 4.6 and asks whether that assumption survives.

It doesn't. When a Claude API request omits the `clear_thinking_20251015` strategy, the handling of earlier `thinking` blocks depends on the model version:

| Class | Keeps all prior thinking | Keeps thinking only for the turn in progress |
| --- | --- | --- |
| Opus | Claude Opus 4.5 and later | Claude Opus 4.1 and earlier |
| Sonnet | Claude Sonnet 4.6 and later | Claude Sonnet 4.5 and earlier |

Claude Opus 4.6 therefore keeps all prior thinking by default. The boundary differs by class: version 4.5 keeps everything on Opus but not on Sonnet. To override the default, the team adds `clear_thinking_20251015` and sets `keep`, using context editing's beta header `context-management-2025-06-27`.